**Limits don't show up for some of our users**

*We've set up our LLM gateway to report limits to Claude Desktop, and it works for part of the company. Could the way people log in be the difference?*

It could, since support depends on authentication and app version:

- **Single sign-on with your identity provider, or a credential helper:** Claude Desktop 19.56994.0 or later is required.
- **Sign-in that your gateway runs itself:** the near-limit notice above the message box requires 19.56994.0 or later. Earlier versions still show the limits under **Settings > Usage**.
- **A static API key, or the `x-api-key` auth scheme:** Claude Desktop doesn't request the limits, so these users won't see them.

Compare the affected users' auth method and version against that list.